**When Anthropic holds the key to a saved password**

Anthropic holds the encryption key, and is able to open the password, for any stored login that the user has set so that Claude signs in without asking. Skipping the request applies in most cases, not in all of them. This trade-off departs from the default of a passkey lock plus approval of each sign-in. Within saved logins for Claude's browser tasks, a beta feature described in the Claude changelog on Dec 18, 2026, the setting that makes this change is named "Always allow."